**Decision Guide: What Happens to Drafted Replies in inbox-manager**

The inbox-manager skill in Anthropic's Small Business plugin drafts email replies and lists them in a digest, a short summary of the owner's inbox. The skill's instructions to Claude about those drafts depend on the situation.

**The digest is finished.** It closes with the approval prompt, which is one question with two possible answers, not three. With eleven drafts waiting, it reads:

```
Send all 11 drafts, or review them one at a time?
```

**The owner has not answered yet.** Nothing goes out. The rule is "Never send before the answer." The skill draws a line between drafting and sending. Drafting is automatic because it saves the hour. Sending is not automatic, because every reply carries the owner's name and becomes a commitment the owner will be held to.

**The owner says "send all."** Claude is told to send every draft and then report what went out.

**The owner asks to review.** Drafts are shown one at a time. The original email sits above each draft so the owner can see what is being answered.

**There is no connector.** The digest stays the same and only its last line changes, because the drafts themselves are now the deliverable:

```
Here are the 11 drafts, ready to copy into your mail client. Want them as
one file or one at a time?
```

The skill regards this last case as a complete outcome rather than a degraded one. Its reason is that the owner has still skipped the hour of triage and the hour of writing.